**Is marking a customer as ZDR-eligible just a technical flag, or am I committing to something?**

You're making a statement to Anthropic. When you mark an end customer as eligible for zero data retention (ZDR) on their Claude Platform user profile, you tell Anthropic that you established their eligibility in the way your terms require. Where your terms require records, the mark also says that you hold those records, and Anthropic might audit them. When you match end customers against Anthropic's eligibility list, record the list version's ID, the date, and the result for each customer.